One back end may serialize requests as JSON while another encodes them as form fields, and both can call Claude Platform OAuth (beta). `/v1/oauth/par`, `/v1/oauth/token` and `/v1/oauth/revoke` on `auth.claude.com` take either style. The rule to respect is agreement between label and contents: a JSON body is labeled as JSON, and a form body is labeled `application/x-www-form-urlencoded`. The header that carries this label is `Content-Type`.